**Why a second diagnostic read shows only new entries**

Reading a tab's diagnostics twice in a row yields only fresh activity the second time, because Claude's browser use tool (`browser_toolset_20260801`) defines these reads as covering the period since the previous one. The format is a single line for each entry. For traffic, a line gives the request's method, URL, status, MIME type and timing, and the member is `read_network`. For console output, the lines are logs, warnings and errors, and the member is `read_console`. Neither is offered to Claude until you enable it, as both start out disabled.